Stage 3 of the canva-creator skill in Anthropic's small-business plugin uses a recommended pacing for Canva generation: 3 candidates per row, one row at a time, with a 30-second gap between rows. The skill's reference puts that at about 12 designs per minute. It also provides a pre-flight budget formula for sizing a run before it starts:

```
total_designs = (Canva-bound rows) × (candidates per row, default 3)
total_api_calls ≈ total_designs × 5
generation_time ≈ (total_designs / 12) minutes
```